**In our multi-agent setup on self-hosted Claude Managed Agents, a coordinator owns the session. Does the order matter between pausing and killing the sandbox?**

It does: pause first, then stop the sandbox. The agent to pause is the session's own agent, and that agent can be a coordinator, as in your case. If you skip the pause and go straight to stopping the sandbox, a new sandbox can repeat the tool call, so the thing you were trying to halt may run again. With the agent paused, continue with the manual stop: stop the sandbox, force-stop the session's work item (its entry in the environment's queue), and then revoke and replace each credential that the sandbox could read.